**Who holds a Plugin and who made it**

Ownership and authorship are reported separately in the Claude Plugins API for Claude Enterprise organizations. The creator may be a user, an Admin API key (an `api_actor` with `api_key_id`, matching the form in the Compliance API activity feed), or unrecorded, which appears as null; that is the `created_by` field. Ownership follows the marketplace. An organization-owned plugin marketplace gives `type: "organization"`, and a member's personal plugin marketplace gives `type: "user"` with the member's `user_id`; that is the `owner` field of the Plugin object.